A landscape gardener mentioned his seasonal workload while answering Anthropic's research questions in November 2026. He wondered whether Claude might draw on those remarks when he next asked for help with a planting schedule.

That can happen under certain conditions. His interview ran on Anthropic Interviewer, the research survey tool on consumer products such as Claude Free, Pro and Max. For sessions completed on or after September 29, 2026, a participant who has enabled Memory may have interview responses added to their Memory or used to personalize future conversations with Claude. This is consistent with the choices the participant makes during the session. Two things matter for the gardener: whether he has enabled Memory, and what he chose while the interview was under way.